**My Claude Design projects show up on the Artifacts page in Claude. Does that mean they've already been moved?**

Not necessarily. The Artifacts page in Claude also lists up to 300 of your most recent standalone Claude Design projects, and those entries open in the standalone version at claude.ai/design. A project that hasn't been moved stays in the standalone version and keeps working there until the site closes on December 14, 2026. It becomes an artifact in Claude only when it's moved, so move or download the ones you want to keep before that date.